# Two engineers discuss a "review only" switch

Priya and Tom maintain a document-editing agent on the Claude API. Its model has preserved thinking, meaning that changes to earlier request content can invalidate Claude's thinking, and it accepts system messages.

**Tom:** When someone flips the switch, I'd drop the edit tools from `tools`.

**Priya:** That costs us the thinking in the conversation. `tools` sits ahead of all of it, so removing, adding, or changing a tool invalidates it, unless the tool is a deferred one. Even a reworded description does it.

**Tom:** Then I edit the system prompt?

**Priya:** The top-level prompt stays the same on every request. We append a message, and Claude treats it as coming from us, the operator:

```json
{ "role": "system", "content": "Review mode is on. Suggest changes, but don't edit the document." }
```

**Tom:** As soon as the switch flips?

**Priya:** It goes after the newest user message, and a message with tool results qualifies. If Claude spoke last, we hold it until the next user message is in place. Misplacing it returns a 400 error.

**Tom:** I'll resend it every turn and delete it when review mode ends.

**Priya:** Neither. Send it once, at the change, and leave it. Deleting or rewording it invalidates the thinking after it. Ending review mode is another change, so that gets a new message. One-turn reminders use a system message that clears itself.

**Tom:** And the document is safe then?

**Priya:** A system message doesn't guarantee that Claude follows it. Our tool runner has to refuse the edits itself. If we want no tool use at all for one request, we set `tool_choice: {"type": "none"}` and keep `tools` as it was.